Mei, a new analytics engineer at a retail chain, is writing an internal note on what Claude Desktop will have available once it is connected to the team's Denodo Virtual DataPort database. She needs the exact names of the tools, not a paraphrase.

The Denodo MCP Connector, a Claude marketplace extension that connects Claude Desktop to a running Denodo MCP Server, lists these tools:

```
get_database_schema
get_view_names
get_view_schema
run_vql_query
validate_vql_query
<database_name>_query_<tagged_view_name>
```

The first five are fixed names that Mei can copy as they stand. The last entry is a naming pattern: a tool of this kind carries a database name, then `_query_`, then the name of a tagged view. Her note should also record that the Denodo MCP Connector requires a Denodo MCP Server (v9, build 20260317 or later) that is running and accessible.